A support engineer, Wen, keeps getting messages from colleagues whose model change was refused and who cannot tell why. She wants her guard script to explain itself.

Her Claude Code `PreModelSwitch` hook (v2.1.251 or later), which runs ahead of a requested model switch, should set `permissionDecisionReason` next to `permissionDecision`. Where the text goes depends on the decision. With `"deny"`, the user sees it as the reason the switch was blocked, and for a `set_model` request it is returned as the error. With `"ask"`, it appears in the confirmation prompt. With `"allow"`, Claude Code ignores it.

```json
{
  "hookSpecificOutput": {
    "hookEventName": "PreModelSwitch",
    "permissionDecision": "deny",
    "permissionDecisionReason": "Opus 4.6 is retired for this project. Use a newer model."
  }
}
```

If Wen wants to show text on an allowed switch, she can return `systemMessage`, which Claude Code displays whatever the decision is.